After setting a workspace's rate limits through Anthropic's Admin API, a script might log the group type from the response to confirm the change. On API version `2026-10-21`, the default of newer SDK and `ant` CLI releases, reading `group_type` there finds nothing, and the API gives no error about it. The same gap shows up when listing rate limits for the organization or for a workspace. The value has moved one level down, so in all of these responses the field to read is `group.type`.